/tasks is the place in Claude Code where MCP tasks can be seen and stopped. An MCP task is a tool call that an MCP server runs as a task, which Claude Code moves to the background while Claude keeps working. The feature entered public beta on Nov 6, 2026. The list is reached with:

```
/tasks
```